The owner of a chain of bakeries asks her outside accountant for a quarterly picture of earnings, assets and debts, and cash movement, each compared with the previous quarter. The accountant uses the financial-statements skill in the Finance plugin for Claude. This skill generates income statements, balance sheets and cash flow statements with period-over-period comparison and variance analysis, which covers all three views the owner wants along with the comparison. It is used when preparing a monthly or quarterly P&L (profit and loss statement) or closing the books. The accountant can upload files, paste data, or connect spreadsheet tools via MCP to supply the numbers. He reviews the statements before sending them, since the plugin's outputs should be reviewed by qualified financial professionals before use in reporting or filings.